**Workspace exists, EFS is on. What am I still waiting for before anything gets sent to it?**

A new Enterprise Frontier Safeguards (EFS) workspace on Claude Platform has two gates.

Test requests wait for Anthropic to approve your first user profile. You get that approval in one of two ways: onboard your first customer, or use one user profile for your whole application.

Real traffic waits until you've confirmed that the bucket change took effect. Before that point, Sealed Safety Data might go to Anthropic-managed storage rather than your bucket.

Track them as separate items, since one concerns profile approval and the other concerns storage.